# Design note: where an MCP server stores webhook subscriptions

**Context.** Under the MCP Events extension (SEP-3415, created 2026-10-05, status Final and kept as a historical record of the accepted design), a client registers a webhook with `events/subscribe`, and the server has to remember the subscription in order to match upstream events against it. Two separate questions follow: whether the state is shared and whether it is durable.

**Expiry.** The store needs a TTL, a time after which an entry disappears. In the SEP's GitHub example, the client keeps its subscription by calling `events/subscribe` once more with the same key. The server extends the TTL and responds with a new `refreshBefore`, plus `cursor` and `deliveryStatus`. When no refresh comes, the key expires and the subscription ends with it.

**Sharing depends on the number of processes.** A single-process server can hold subscriptions in memory with a TTL. Several replicas behind a load balancer cannot, because an upstream event may land on one replica while the matching subscription was created on another. Those replicas need shared state. Redis with key TTL is the obvious fit and is what the example shows, but it is illustrative and not normative. Any shared store with expiry does the job.

**Durability depends on the TTLs granted.** With short TTLs, the extension does not ask for durable state. A lost entry is created again at the client's next refresh. The cursor that the client persisted, an opaque marker for resuming, then covers the gap, provided the event type is backed by a durable upstream. A server that grants no-expiry subscriptions is in a different position and would need this state to be durable.